**Q: Closed the dialog before copying my SCIM token in Claude for Government. How do I view it again?**

You can't. Claude for Government reveals the full SCIM secret token, the bearer token your identity provider uses for directory sync, a single time, right after you create it. From then on the token table lists only a short hint made of the token's last few characters.

To recover, click **Generate token** on the Identity and access page to create a new one, and revoke the token you lost. This time, copy the value into your identity provider before you click Done.